**Q: After an upgrade, `claude gateway` won't start and complains about a policy key. The same config only gave a warning before. Why?**

A: Claude Code 2.1.300 made this check stricter. When `claude gateway` meets a `desktop:` policy key that Claude Desktop cannot use from a gateway, it now stops at start and names the key. In earlier versions it started anyway and gave a warning, which is why the same configuration used to run. The key named when the gateway stops is the one causing it: a `desktop:` key that Claude Desktop can't use when it comes from a gateway.